**Since dropping a definition gives a 400 after async use, how do I retire `run_tests` partway through a conversation?**

Leave the definition in place and withdraw the tool another way. On the Messages API, a tool that was answered as an async call (with `status: "running"`) must stay defined in every later request. To stop Claude from calling such a custom tool, use a `tool_removal` block, which belongs to mid-conversation tool changes, a beta feature.

On a model without mid-conversation tool changes, answer each further call with a `failed` result that says the tool is no longer available:

```json
{
  "type": "tool_result",
  "tool_use_id": "toolu_07",
  "content": "run_tests is no longer available.",
  "status": "failed"
}
```

A `failed` result's `content` must be non-empty text, and the block can't also have `is_error`.